`strictKnownMarketplaces`, Claude Code's managed allowlist of plugin marketplace sources, can mix source types in one array. The `managed-settings.json` below has three entries: the GitHub repository `acme-corp/approved-plugins`, the GitHub repository `acme-corp/security-tools` pinned to the `v2.0` ref, and a hosted `marketplace.json` URL. Users can add and install plugins from these sources only.

```json
{
  "strictKnownMarketplaces": [
    { "source": "github", "repo": "acme-corp/approved-plugins" },
    { "source": "github", "repo": "acme-corp/security-tools", "ref": "v2.0" },
    { "source": "url", "url": "https://plugins.example.com/marketplace.json" }
  ]
}
```